# New mod interfaces in Claude Code 2.1.333

Claude Code, Anthropic's agentic coding tool, can be extended by mods, which come with plugins, hook events and make calls on an object named `$`. Version 2.1.333 widened what a mod can know, show and offer.

**Knowing who asked.** The value `next.origin` describes where a call or event came from. On a mod's own `$` calls it gained `pluginId`, along with `isOfficial` where that applies. Mod tests that compare that origin exactly need the new fields. A mod can also provide nouns, whose methods other mods call. On a mod noun's events, `next.origin` gained `agentId` and `tool_use_id`, which let a hook tell which subagent or tool call made the request.

**Reading engine state.** Under `plugin: "engine"`, `$.state` gained values that a mod may read but not write: the permission mode and rules, MCP servers, terminal focus and the loaded plugins.

**Showing things to the user.** Three new options on `$.ui.toast`, namely `place`, `key` and `priority`, allow a mod to keep, replace and remove one line on the notification bar. The call `$.ui.open` gained `wait`. With it, the call resolves when the pane closes, and it carries the `value` passed to `$.ui.close`.

**Streaming from a noun.** Nouns can now have streaming methods. The author writes such a method as `async function*`, and a second parameter that has no default is handed `{ signal }`. In `/plugin`, a new `Used by` row lists the mods that call a noun a mod provides.